**Swapped our `read:org_audit` key for a new cross-organization Claude key under Centralized Management. What should be ticked, and why might the job still not list members?**

A replacement for a `read:org_audit` key, created on admin.claude.com, takes these four scopes instead:

- `read:compliance_activities`
- `read:compliance_user_data`
- `read:compliance_org_data`
- `read:rbac_groups`

Reading members, invites, or custom roles takes something more: a separate key with `read:members`, created in each organization. So if your job lists members across three organizations under the parent, plan on the cross-organization key with the four scopes plus three `read:members` keys. A job that never reads members, invites, or custom roles doesn't need those extra keys.